One credential for the entire admin toolkit: that is what the infrastructure lead of an online chess academy hopes for. Her toolkit manages members, service accounts and federation rules in a Claude Console organization, and it also pulls the Compliance API's Activity Feed.

An `org:admin` OAuth token comes close. The default SDK client and the `ant` CLI read it automatically from `ANTHROPIC_AUTH_TOKEN` and send it as `authorization: Bearer`. It covers nearly all Admin API endpoints of a Console organization, including the OAuth-only ones such as service accounts and federation rules.

The Activity Feed is outside its reach and takes an Admin API key (`sk-ant-admin...`), so the toolkit needs both credentials. She should run that part separately, because the SDK and CLI use the API key when both variables are set. A token bound to a workspace other than the Default Workspace also can't use `/v1/organizations/webhooks`.